A phone alarm reminds Mateus every Monday to check his competitors' prices for the bicycle parts he sells online. Some weeks he dismisses it and forgets. He already has a prompt that gets Claude to do the check properly, so all that's missing is something to start it.

Scheduled tasks in Claude in Chrome fit this need. The extension can run recurring browser tasks automatically on a daily, weekly, monthly, or annual schedule, and it only has to be set once. Mateus first saves his prompt as a shortcut, which is a stored prompt that can be reused. He then clicks the clock icon in the upper right corner of the extension panel to schedule that shortcut and picks weekly. Claude in Chrome is available on Pro, Max, Ultra, Team, and Enterprise plans, in Google Chrome only.